**Q: I've run funnels for years and always start with the step where we lose the most people. Does the metrics-review skill back that up?**

It does. The metrics-review skill in Anthropic's product-management plugin calls the biggest drop-off points "your highest-leverage improvement opportunities." To find them, it advises mapping the full funnel and measuring conversion, the percentage of users moving from one stage to the next, at each step. It also says to segment conversion by source, plan and user type, since different segments convert very differently, and to track conversion over time to see whether it improves as you iterate on the experience.